**Less configuration detail returned from remote sessions**

Getting a shorter answer, or a refusal, when asking a Claude Code session about its hooks, status, settings or permission rules does not mean the session's behavior is different; what is in force there stayed the same. Version 2.1.325, from November 13, 2026, limited such requests when they travel over a self-hosted or cloud session's connection.